Hiroshi, a protein chemist, asked Claude to interview him about his research and is now drafting each reply like a methods paragraph, polishing it for ten minutes before sending. At this pace the interview will take his whole afternoon.

The interview lesson in Claude Academy's AI Fluency for Scientists (beta) tells learners to go faster. Answer Claude's questions one at a time, keep it quick, and accept rough answers. Hiroshi can type his replies or speak them, whichever suits him at the bench. One limit still applies: his answers should stay within his sharing rules, the rules he wrote earlier in the course about which data he is comfortable giving an AI. If a question leads toward material those rules exclude, he leaves it out. Claude then uses his answers to fill in his context files.